Before any marketing copy is written, Claude is supposed to know what type of content it is, what it is about, who will read it (their role, industry, seniority and pain points), which 2-4 key messages it carries, what tone it takes and how long it runs. Length may be stated as "280 characters", "3 paragraphs" or "1000 words", for example. Missing items are to be asked for first, although tone can be left out when a brand voice is configured. This six-input checklist belongs to draft-content, a skill in the marketing plugin of Anthropic's anthropics/knowledge-work-plugins repository.